**`reason` is `scan_invalid_archive`, yet I've reviewed every skill and the wording is harmless. What did the scanner object to?**

Not the wording. With this `errored` result in the Plugins API, the content scan refused or could not process the archive and never checked what the files say. Causes include:

* **Very repetitive content** in the files.
* **Two colliding paths** that differ only in letter case, Unicode normalization, or trailing dots and spaces. Rename one of those files.

Running the scan again does not help, so change the files and store them as a new version. Requests that send the `ce-plugins-2026-09-01` beta see this value with hyphens in place of underscores.